`origin, size, root = body.splitlines()` looks tidy, and a Python developer at a genealogy website ships it to read the signed statement at the head of Anthropic's access-event log. It would raise an error the day a fourth line appears.

That statement is a checkpoint of the Access Transparency transparency log, a beta part of the Compliance API. Its body begins with three lines: the origin, the tree size in decimal and the base64 root hash. With illustrative values:

```text
axt.anthropic.com/25f6429a-3293-49bf-afed-cb312911554b
1207
C6C4HzGRqDNlbu54LWCvpDX0NcB5DRTmLcjM4u5vWUI=
```

Additional lines may come after the root hash. A verifier ignores the ones it does not understand, but they stay in the bytes passed to signature verification, because the signature covers them. The safer Python takes the first three and tolerates more:

```python
origin, size, root, *extra = body.splitlines()
tree_size = int(size)
```